A Claude Code corporate launcher is an executable script at an absolute path, such as `/opt/corp/launcher`, that `CLAUDE_CODE_PROCESS_WRAPPER` points to (v2.1.208 or later, ignored on Windows). Claude Code runs it with the full Claude Code command as its arguments. The script performs the organization's setup and must end with `exec "$@"` so that it replaces itself with Claude Code.

```bash
#!/bin/sh
# Your organization's setup: enter the sandbox, apply
# network controls, or inject credentials.
exec "$@"
```

Make the file executable with `chmod +x`.